To keep track of how Claude Code is being used across an organization, an administrator has two guides to consult. One addresses analytics on a team's usage, and the other addresses monitoring through OpenTelemetry. They are listed as "Team usage analytics" and "Monitoring with OpenTelemetry" among the deployment references that Claude Academy provides for Claude Code.